**Environment inspection in Claude agents**

Environment inspection is the practice of letting Claude observe and understand the results of its own actions while it works as an agent. Developers who build agents with the Claude API often overlook it. The concept matters because Claude operates blindly: performing an action does not by itself tell Claude what the action changed. For Claude to work effectively, the agent needs tools and instructions that let Claude see each outcome and understand it.